Knowing your own field is not enough to divide work well between yourself and an AI, and neither is knowing what AI can do; both kinds of knowledge are needed together. Claude Academy's AI Fluency Framework Foundations course states this as the condition for effective Delegation, its first core competency. The course treats that competency as essential for anyone who wants their work with AI systems to be effective and efficient.